Forty tabs are open in a grant writer's browser on her Debian workstation, and her conversation with Claude keeps getting lost among funder pages and spreadsheets. She has no wish to move to a command line either. She would like Claude to have a window of its own.

Claude Desktop for Linux does that. Anthropic released it in beta on June 30, 2026, so that Linux users can work with Claude in a dedicated app instead of a browser tab or the terminal. The app brings together chat, Claude Cowork, and Claude Code, and it runs on Ubuntu and Debian, on x64 and arm64. Setting it up involves adding Anthropic's apt repository and running one install command:

```
sudo apt install claude-desktop
```

From then on she opens Claude as an application, separate from her tabs.